# Making a before-and-after comparison of two agent versions valid

A developer who edits an agent's prompt to improve its dynamic workflow runs in Claude Managed Agents (beta) will want to compare results. The comparison means something only if the "after" run used the edited agent, and versioning decides that.

Agents are versioned under a stable ID. When `agents.update()` changes an agent, a new version appears under the same ID. A session created before the update keeps its original version, so another run in that session measures the old prompt. The "after" sample has to come from a new session, and one that pins no version picks up the change.

Two references can hold the old version in place. The first is a version pinned in the developer's code, which must be edited to the new one. The second is a listing in another agent's `subagents.predefined_agents` or `workflows.predefined_agents`. It stays at its listed version until the listing agent is updated with the list sent again, naming the new version or none.

Each new run has a new workflow, so the comparison should cover both workflows as well as the outputs. The agent prints a workflow on request, in a paid turn and from its own context. Four questions apply to each one:

- Does any phase rely on a list that could be empty?
- What do the agent prompts mean by "passed", "confirmed" and similar words?
- Does a phase return a value that no later phase uses or checks?
- Do agents meant to judge independently have prompts that keep them from each other's files?